After a sports coach taps "Ask to steer camera" in a training app, the arrow buttons should light up only if the athlete agrees, and go dark again if the athlete later takes the permission back. The app's developer needs to learn where those answers show up.

In the Zoom Meeting SDK, the outcome of an app's own request to control a remote camera arrives in `onCameraControlRequestResult`, a callback of `IMeetingVideoCtrlEvent`. The Zoom plugin's Windows Meeting SDK guide handles three results. `CameraControlRequestResult_Approve` means the camera can now be controlled, `CameraControlRequestResult_Decline` means the request was declined, and `CameraControlRequestResult_Revoke` means control was revoked.

```cpp
void onCameraControlRequestResult(
    unsigned int userId,
    CameraControlRequestResult result) override
{
    switch (result) {
        case CameraControlRequestResult_Approve:
            // Our request was approved - can now control camera
            break;
        case CameraControlRequestResult_Decline:
            // Our request was declined
            break;
        case CameraControlRequestResult_Revoke:
            // Our control was revoked
            break;
    }
}
```

He can enable the buttons in the first case and disable them in the other two.